A business school lecturer is planning a course that moves from company fundamentals to chart signals, then to portfolio risk, and finally to the wider economy. He wonders whether one add-on for his AI assistant could supply data for all four units. The listing for Finance Toolkit, a plugin in the Claude marketplace, describes coverage that lines up with his syllabus. It names financial statements, historical prices and analyst estimates as available data. For calculated measures, it claims 80+ fundamental ratios, 30+ technical indicators, 20+ risk and performance metrics, and 50+ macro and fixed income indicators. He can match the ratios to the first unit, the technical indicators to the second, the risk and performance metrics to the third, and the macro and fixed income indicators to the last.